Which ready-made policy keeps a service inside one workspace? The developer of a museum-shop inventory describer scrolls through the options in AWS, looking for one that fits a holiday pop-up with its own workspace. None does. The five AWS managed policies for Claude Platform on AWS are `AnthropicFullAccess`, `AnthropicReadOnlyAccess`, `AnthropicInferenceAccess`, `AnthropicLimitedAccess` and `AnthropicSelfHostedEnvironmentAccess`, and every one applies to `Resource: "*"`. They differ in which actions they grant, not in which workspace they cover.

Confining the pop-up's principal takes a custom IAM policy whose `Resource` is the workspace ARN, built on this format:

```text
arn:aws:aws-external-anthropic:{region}:{account-id}:workspace/{workspace-id}
```

The region matches the one the workspace is bound to, and the last segment is the tagged workspace ID (`wrkspc_...`). Use the custom policy in place of the managed one.